After a first round of scripted edits to a Word policy document succeeds, a nonprofit's systems administrator asks whether the positions found earlier can be reused for round two. The docx skill that Anthropic's November 19, 2025 article on creating Skills shows as an example says no. In its redlining workflow, Claude applies tracked changes in batches, one script per batch, and line numbers change after each script run. The skill therefore tells Claude always to grep (search) `word/document.xml`, the file with the main document contents, immediately before writing each script. That search does three jobs. It verifies the text content, it shows how the text is split across `<w:r>` elements (the runs that hold text), and it supplies current line numbers for the script that follows.